**How to watch a Claude Managed Agents coordinator and its subagents live (Python)**

In a multiagent session on Claude Managed Agents (beta header `managed-agents-2026-04-01`), a coordinator agent runs on the primary thread and each subagent runs on a child thread. A stream connection previews only the thread it reads, so you need one connection per thread. Using `event_deltas` on thread streams requires `anthropic>=0.118.0`.

1. Open the session-level stream with `event_deltas=["agent.message"]`, and fold `event_start`, `event_delta` and `agent.message` into one snapshot.
2. Handle the three coordination events, which appear only on the primary thread: `session.thread_created` (a child spawned), `agent.thread_message_sent` (a task was handed off) and `agent.thread_message_received` (a child reported back).
3. When a child spawns, start a background thread that streams it.
4. Ignore tool calls that carry `session_thread_id`. They are cross-posted from a child, and that child's watcher already shows them.

```python
import threading
from anthropic.lib.sessions import accumulate_managed_agents_event

BETAS = ["managed-agents-2026-04-01"]
snapshot = None
with client.beta.sessions.events.stream(
    session.id, event_deltas=["agent.message"], betas=BETAS
) as stream:
    for ev in stream:
        if ev.type in ("event_start", "event_delta", "agent.message"):
            snapshot = accumulate_managed_agents_event(snapshot, ev)
        elif ev.type == "session.thread_created":
            threading.Thread(target=watch_child, daemon=True,
                             args=(ev.session_thread_id, ev.agent_name)).start()
        elif ev.type == "agent.thread_message_sent":
            print("task sent to", ev.to_agent_name)
        elif ev.type == "agent.thread_message_received":
            print(ev.from_agent_name, "reported back")
        elif ev.type == "agent.tool_use" and not ev.session_thread_id:
            print("tool:", ev.name)
        elif ev.type in ("session.status_idle", "session.status_terminated"):
            break
```

Here `watch_child` is your own function, which opens `client.beta.sessions.threads.events.stream(thread_id, session_id=session.id, event_deltas=["agent.message"], betas=BETAS)` with its own accumulator. The underlying HTTP route is `GET /v1/sessions/{session_id}/threads/{thread_id}/stream`. Despite the SDK method name, it is not `/threads/{thread_id}/events/stream`. The thread endpoints are beta-gated, so a 404 means either a wrong path or a missing managed-agents beta header.